**Q: Minimum set of keys for a Claude Desktop fleet profile that connects to Claude for Government?**

Three keys are required:

| Key | Value |
| - | - |
| `bootstrapUrl` | `https://<claude-for-government-host>/gateway-api/user/bootstrap` |
| `disableDeploymentModeChooser` | `true` |
| `deploymentMode` | `3p` (required on Claude Desktop 4.16336.0 or later) |

The first points the app at Claude for Government; substitute the host provided to your agency and keep the full path. The second hides the claude.ai sign-in option, and the third keeps the app on Claude for Government. No other keys are needed to connect, because Claude for Government supplies everything else per user after sign-in. On Linux, add `deploymentMode` only once the device runs 4.16336.0 or later. An agency that distributes Claude Desktop updates itself adds one more key, `disableAutoUpdates`, on macOS or Windows.